Fatima runs a small online shop for handmade ceramics and looks after its code herself. She has installed an add-on that is supposed to suggest ways to automate her work in Claude Code, and now she wonders what she has to type to get those suggestions.

The add-on is the Claude Code Setup plugin from anthropics/claude-plugins-official, and it is used through natural-language requests. Its usage examples are ordinary sentences:

```
"recommend automations for this project"
"help me set up Claude Code"
"what hooks should I use?"
```

The first two are broad, and the third names one category, hooks, which are automatic actions such as auto-format and auto-lint. Claude uses the plugin's read-only skill to scan the codebase and recommend the top 1-2 automations in each category: MCP servers, skills, hooks, subagents and slash commands.